Midway through a nightly build launched from Claude Code, Amara opens `/tasks` and sees an alarming line next to her job. She wonders whether to give up on it. The build is an MCP task, a long Model Context Protocol tool call that runs on the MCP server, and lines such as `reconnecting…` are its status messages. They appear in the task's `/tasks` entry or in its closing transcript line, and they mean Claude Code can't reach the server or the task. While one is visible in `/tasks`, the job may still be running, and Claude Code goes on checking it.

Some messages linger. Those mentioning `300s`, such as `server '<name>' did not reconnect within 300s`, and the configuration messages remain on the entry even after contact returns, so their presence alone doesn't prove the server is still unreachable.